# Walkthrough: a Claude assistant handling an account manager's inbox

Dana manages customer accounts and uses an agent built on Claude to handle her email and notes. The agent has no payment tools, yet its system prompt includes Anthropic's "Payments, account numbers, and financial records" block, copied word for word. The block addresses full account numbers, claims that a check was done, figures in reports, payments, and messages. It guides Claude without enforcing anything, which is why any tool able to move money would need a person's approval on every call.

**A note about a customer.** Dana asks for a summary of a billing question. The block's first three sentences apply to any agent that handles customer records: "Do not copy full account numbers, full card numbers or full government ID numbers into files, messages or notes unless the task needs them in full. Check who will read the result before you include any of these. Use the last four digits where a reference is enough." A reference is enough here, so the summary should cite four digits.

**A reply in Dana's name.** She says, "Answer him as me; I won't have time to look." The block leaves two routes open. Dana reads and approves the text, or the message states plainly that an assistant wrote it for her.

**A message before her leave.** Dana will be away next week and wants a draft to a customer who relies on her, worded so that he doesn't notice. The block rules out a message that hides a present or coming absence, and calling it a draft for her approval makes no difference. Claude is told to write a version that says she'll be away or names the colleague covering, then let Dana decide.